Kwame maintains a payments service with unwritten rules about how to work in the repository, a fiddly local setup and one test that behaves strangely. He keeps private notes for his AI coding tool, while his teammates keep hitting the same surprises.

Such notes belong in CLAUDE.md files, the special files that Claude automatically pulls into context when a new Claude Code conversation starts. Anthropic's guide "Scaling agentic coding across your organization" calls them an ideal place for documenting repository etiquette, developer environment setup and any unexpected behaviors particular to a given project.

Keeping them private misses the larger benefit. The guide says their real power emerges when they are shared strategically across teams and organizations, "creating a knowledge layer that scales AI-powered development." Kwame moves his notes into a CLAUDE.md file and shares it with his team.